**`systemPrompt` / `system_prompt` as a plain string**

`systemPrompt` in the TypeScript Claude Agent SDK and `system_prompt` in the Python one set a custom system prompt when they are given a plain string. In TypeScript the field sits in the `options` object of `query`, and in Python it is an argument of `ClaudeAgentOptions`. A string is the alternative to the minimal default used since v0.1.0 and to the `claude_code` preset.

```typescript
const customResult = query({
  prompt: "Hello",
  options: {
    systemPrompt: "You are a helpful coding assistant"
  }
});
```

```python
options = ClaudeAgentOptions(system_prompt="You are a helpful coding assistant")
```